Adding a single skill, subagent, hook, or MCP server to Claude Code does not require a plugin, the directory format that bundles components into one installable unit. Each of those four can be set up standalone. For example, to make one skill usable across all the projects on your computer, save it in `~/.claude/skills/`.